**I assumed `/ship` would run however it reached Claude Code, but I've hit both `Nothing started. /ship starts only from a line that you type` and `This session was started by another session`. What are the rules?**

Those messages reflect two separate conditions on Claude Code's pull request commands, `/ship` and `/steward`. The first is that you type the command yourself at the Claude Code prompt; that resolves `Nothing started. /ship starts only from a line that you type`, its `/steward` counterpart, and messages opening with `Nothing started. This line`. The second concerns the session: `This session was started by another session` tells you to run the command in a session that you started yourself.